**Model requests from a run's threads and organization limits**

Model requests issued by the threads of a workflow run in Claude Managed Agents (beta) are counted under the organization's existing Messages API rate limits. The limit that applies is the one for the model each thread uses, and the organization's other traffic counts toward it as well. Since a run is an agent-written program driving many agents, leave room for it in those limits or request higher ones.